**Three of our services each carry a copy of the same Claude tool loop. Does Anthropic offer something so we can stop maintaining it?**

Yes, the tool runner. A hand-written loop on the Claude API sends a request, appends the whole response with its thinking blocks unchanged, runs each requested tool, returns the `tool_result` blocks, and repeats while `stop_reason` is `"tool_use"`. The tool runner runs that same loop for you, so it can replace the copies in your services.

Any service that keeps its manual version should hold to three habits for agents with thinking: read blocks by type, send each response back whole, and only add to the history.